**`{ type: "disabled" }` is rejected by Opus 5.6, Sonnet 5.6 and Opus 5.5**

`thinking: { type: "disabled" }` is the Claude API setting that asks for a response without thinking. Claude Opus 5.6, Claude Sonnet 5.6 and Claude Opus 5.5 refuse it with a 400 whatever effort level the request uses, because thinking is always on for them. They answer a thinking budget with a 400 as well. The remaining control over thinking depth is `output_config.effort`, shown here with the TypeScript SDK's `client`:

```typescript
const response = await client.messages.create({
  model: "claude-opus-5-6",
  max_tokens: 16000,
  output_config: { effort: "low" },
  messages: [{ role: "user", content: "Name the capital of Peru." }],
});
```